A podcast producer's research assistant keeps running notes on guests through two home-made functions, one to save and one to load. Fixing a single line means rewriting a whole note, and retitling an episode leaves stale copies behind.

The Claude API memory tool covers a fuller set of operations on files that persist between sessions. It works in a `/memories` directory and supports six commands: `view`, `create`, `str_replace`, `insert`, `delete` and `rename`. With them, Claude can read a guest file, start a new one, replace a piece of text, add text to an existing file, remove an outdated file or give it a new name.

The tool is client-side, so the developer's implementation carries out each command and controls storage. The reference implementations have no built-in access control, and secrets such as passwords or tokens must stay out of the files.